The account-level outbound calling endpoints of the Zoom Phone API start directly at `/phone/outbound_calling`, with no ID in the path prefix. They span three paths, one for countries and regions, one for the exception rule collection and one for a single exception rule, each with two operation IDs.

```
GET    /phone/outbound_calling/countries_regions                   GetAccountOutboundCallingCountriesAndRegions
PATCH  /phone/outbound_calling/countries_regions                   UpdateAccountOutboundCallingCountriesOrRegions
GET    /phone/outbound_calling/exception_rules                     listAccountOutboundCallingExceptionRule
POST   /phone/outbound_calling/exception_rules                     AddAccountOutboundCallingExceptionRule
DELETE /phone/outbound_calling/exception_rules/{exceptionRuleId}   deleteAccountOutboundCallingExceptionRule
PATCH  /phone/outbound_calling/exception_rules/{exceptionRuleId}   UpdateAccountOutboundCallingExceptionRule
```